**`stopped` does not name its cause**

`{"type": "stopped"}` is a `result` on `workflow_run.status_ended`, the final event of a workflow run (an execution of an agent-written program) in Claude Managed Agents (beta). It is sent when the agent stopped the run or the session was archived, and the event leaves out which one happened. Those two causes should not be treated as a complete list.